A wine-subscription service lets its recommendation agent keep lasting notes on member tastes. The agent started recording nonsense, so the developer halted it at 14:00 and began fixing the notes, only to find a new bad entry from 14:35.

Those notes sit in a memory store, and on a self-hosted Claude Managed Agents server a pause doesn't cut off writes to it right away. The worker's token can write for up to an hour, even once the agent's status reads `paused`. An entry 35 minutes later falls within that window.

The developer does all the steps to stop the sandbox, the environment where the session runs, without skipping any. After that comes an audit of memory changes, covering the time after the pause as well as before it, so that late entries are found along with the earlier ones.